To keep a Claude API conversation going through calls to tools that the application runs, begin with a request carrying the user message and the `tools` array. A response may request one tool or several, each in a `tool_use` block. Execute each one, then send a follow-up request made of three parts: the original messages, the assistant's response, and a user message containing the outputs as `tool_result` blocks. The condition for another pass of this `while` loop is `stop_reason == "tool_use"`.